**`agent.thread_message_received`**

`agent.thread_message_received` is a Claude Managed Agents (beta) multiagent event recording an incoming message. The recipient is the thread whose stream carries the event, a thread being one agent's context-isolated event stream. The payload includes `from_session_thread_id`, `from_agent_name` and `content`. When it appears on the primary stream, the session-level one that belongs to the coordinator, an agent has sent the coordinator either a report or a question.